**Writing a setup README for my team, and a couple of us are on Windows. Is one `export` line enough to get everybody's Claude key configured for good?**

No, on two counts. Here is the usual line for a Developer API key, the secret that lets code call the Claude API:

```bash
export ANTHROPIC_API_KEY="sk-ant-..."
```

First, it sets the variable only for the shell session where it runs, so it isn't a permanent configuration. Making `ANTHROPIC_API_KEY` available in every new shell is a separate setup. Second, setting the variable on Windows is also handled separately from this bash command. Your README should describe the line as a per-session step and give distinct instructions for the persistent and Windows cases. Once the variable is set, the Claude SDK and the CLI read it automatically.